**Keys on the Installed plugin list in Claude Code**

The plugin list on the **Installed** tab of Claude Code's `/plugin` panel responds to a few keys. **Space** enables or disables the selected plugin, **f** favorites it, and **Enter** opens its details. Typing text filters the list by plugin name or description. At the bottom of the list, a collapsed header groups the disabled plugins, except for any that you have marked as favorites.